A platform engineer at a logistics firm keeps some agent environments on Anthropic Cloud and runs others as self-hosted. She wants her Terraform code to look up both kinds without learning two separate lookups.

The Anthropic Terraform provider has one data source for this, `anthropic_beta_environment`. It reads a unified Environment resource that covers both cloud and self-hosted environments, so the same block serves either kind. The provider is in public beta, and breaking changes may require updates to her configuration. Its only official source address is `anthropics/anthropic`, and `terraform init` installs it from the Terraform Registry.

```hcl
terraform {
  required_providers {
    anthropic = {
      source = "anthropics/anthropic"
    }
  }
}

variable "environment_id" {
  type = string
}

data "anthropic_beta_environment" "example" {
  environment_id = var.environment_id
}
```